# Four ways a demand letter fails, according to demand-draft

The demand-draft skill in the claude-for-legal litigation-legal plugin ties its drafting rules to specific harms. This catalog pairs each failure that the skill describes with the instruction meant to prevent it.

**1. The unchecked letter.** A demand can waive privilege or constitute an admission because no one paused to look. The skill's answer, which it considers most of its value, is to refuse to draft until privilege, waiver, admission and settlement-communication posture have each been consciously addressed.

**2. The partial cite.** When a contract citation backs only part of the demand, the counterparty can reply with the full text and flip the posture. A pinpoint cite, meaning a reference to a particular section, therefore has to support the entire proposition. For a claim that a section requires payment within a set window upon invoice receipt, that section must cover the obligation, the trigger and the window. If it does not, the cite is split across sections or the proposition is narrowed.

**3. The overreach.** A letter that over-asserts invites a response listing every overreach, which shifts leverage and burns the next round. In the skill's view, the strongest letter concedes its weak points so that the counterparty can't.

**4. The rerun.** A letter that reads like a copy-paste of the previous one signals that nothing has changed. Where prior correspondence exists, Claude is told to keep the same characterization of the breach, the same framing of the core obligation and the same name for the transaction, without lifting whole sentences. The new letter should advance the posture through new facts, a new deadline or a new consequence.